# Decision guide: Server-side Auto mode checks and Manual mode shell commands

Despite its name, the **Server-side Auto mode checks** setting (`inferenceGatewayAutoModeServerChecks`) also affects **Manual** mode. On an LLM gateway deployment of Claude Desktop 19.28495.1 or later, it determines whether Claude tab sessions in **Manual** mode ask the model provider behind the gateway for a safety review.

**Leave it on if you want those sessions reviewed.** The provider looks at shell commands and at the sub-agents that Claude starts. When it flags a command, the command is stopped outright, and no user gets an approval request that could let it through. Choose this when your gateway and provider can return verdicts, the provider's decisions on each action.

**Turn it off if the review requests have to stop**, for example because Claude tab turns fail in **Manual** mode. Setting the key to `false` ends the requests. Nothing reviews shell commands in **Manual** mode after that, and by default no approval prompt appears for them either.

**Compare with older versions.** Before 19.28495.1, shell commands in Claude tab **Manual** mode sessions on a gateway run without a review and, by default, without an approval prompt. Turning the setting off returns newer devices to that behavior.

**Account for Auto mode before you choose.** Claude Code's built-in safety check, which can take over the review in Auto mode, ends on February 16, 2027, at 10 AM Pacific Time (18:00 UTC). After that, Auto mode relies on the provider's review, and users on devices where this setting is off can see approval requests and refusals for actions that need a review.